**Honestly, I want AI to do my assignments so I have more free time. Is that what the AI Fluency for Students course on Claude Academy will show me?**

No, the course aims at something different. The stated goal of AI Fluency for Students is to transform AI from a tool that does work for you into a partner that helps you do your work better. In that picture the work stays yours, and AI helps you improve it. The course outline matches this goal: after the 4D Framework, it looks at AI as a learning partner and a career planning tool, and it finishes with what it means to be "the human in the loop." It also treats deciding what not to automate as part of fluency.